Searching a real estate brokerage's internal tool directory for "listing-helper" returns two Claude plugins, and the developer suspects a duplicate bug.

Both records can be valid. The Plugins API for Claude Enterprise organizations returns plugins from organization marketplaces and from members' personal marketplaces, and `name` is unique only within one marketplace. The `owner` field shows which kind each plugin is:

```json
{"type": "organization"}
```

```json
{"type": "user", "user_id": "user_..."}
```

The first shape marks an organization-owned plugin, whose `name` is fixed. The second marks a plugin in a member's personal marketplace, whose `name` changes if that member renames it in claude.ai. Each object also has a `marketplace_id`, prefixed `marketplace_`. Showing `owner` and `marketplace_id` beside the name lets agents tell the two results apart, and the directory can link records by `id`.